"How do I read a value that the gem has no method for?" asks an engineer on a language-school scheduling product. Her workaround is to turn each Claude API response into JSON, parse it again, and pick the value out of the result.

With the Anthropic Ruby SDK, the round trip is unnecessary. Parameter and response objects support bracket access in the form `obj[:prop]`, and it reaches all fields, including ones that the SDK doesn't know about. Ruby pattern matching in the form `obj => {prop: prop}` is also available, and it can destructure the known fields.

```ruby
anthropic = Anthropic::Client.new
message = anthropic.messages.create(
  max_tokens: 1024,
  messages: [{role: "user", content: "Suggest a slot for a beginner class."}],
  model: :"claude-opus-5-6"
)

puts(message[:my_undocumented_property]) # placeholder name for an unknown field

message => {content: content}            # a known field
```

For her unknown field, brackets are the form to use.